**Q: Our test suite mocks HTTP by patching `httpx`, and so does our tracing library. Anything to change for Anthropic Python SDK 1.0?**

Yes. Version 1.0, released August 20, 2026, switched the SDK's HTTP layer from `httpx` to `httpx2`, a maintained fork with a compatible API. If you depend on mocking or tracing libraries that patch `httpx`, call the alias function at startup:

```python
import httpx2

httpx2.alias_httpx()
```

Check your client construction too. A custom `http_client`, a `Timeout`, or a transport object now has to be built from `httpx2` instead of `httpx`. Code that uses the SDK's `DefaultHttpxClient` helpers can stay as it is, since 1.0 left those helpers unchanged.